**In a Claude Code transcript I pulled through the Compliance API, a prompt is followed by an assistant message with nothing in it. Did Claude really stay silent?**

Not necessarily. Check the message's `provenance`. In local session transcripts (sessions that ran on a user's machine, available to Claude Enterprise organizations), a turn whose client closed the connection or canceled the request before the response completed looks like this, abridged:

```json
{
  "role": "assistant",
  "model": null,
  "provenance": {"type": "content_unavailable", "reason": "client_aborted"},
  "content": []
}
```

The response was not captured. The user may have watched part of an answer stream in, but that partial output is left out of the transcript. You will see `client_aborted` on assistant-role turns only, never on user messages.